An associate dean overseeing several law school clinics asks one director what the AI plugin actually records about her program after setup.

The director can point to the practice profile that the `cold-start-interview` skill writes for the legal-clinic plugin in Anthropic's claude-for-legal repository. It follows the CLAUDE.md template and is saved at:

```
~/.claude/plugins/config/claude-for-legal/legal-clinic/CLAUDE.md
```

Its six key sections are:

- **Clinic profile:** name, school, practice areas, jurisdiction and student count.
- **Supervision style:** which of three models was chosen, with flag triggers if applicable.
- **Practice-area templates:** intake and document templates per area.
- **Jurisdiction:** state, courts and local rules ingested.
- **Semester:** when students turn over.
- **Handbook path:** where the ingested handbook lives.

The file exists so that every other skill in the plugin, and every student who runs the `/ramp` onboarding command, reads from the same clinic context.